**Handover memo: looking after our Claude Tag Bundle credentials**

You are taking over the credentials that we manage through the Claude Tag API, a beta available only to Claude Enterprise organizations. Each one pairs a secret in `auth` with `allowed_hosts` and `path_prefixes`, which decide the requests from Claude that receive it. Four habits will cover most of the work.

**Replacing a secret.** Update the credential with the new secret in `auth`, alongside its existing `type`, and the stored secret is overwritten. Send `headers` for `bearer`, listing every header and its value, not only the one that changed. Send both `username` and `password` for `basic`, `key` for `gcp_service_account_key`, and `private_key` for `oauth2_jwt_bearer`. A body for a `basic` credential looks like this:

```json
{"auth": {"type": "basic", "username": "NEW_USERNAME", "password": "NEW_PASSWORD"}}
```

**Editing the other fields.** The body above leaves the name, hosts, and paths untouched, because omitted fields keep their values. A new `display_name` replaces the old one. Lists are swapped wholesale: sending `allowed_hosts` with one entry leaves the credential with that one entry, and `path_prefixes` works the same way.

**Handling `null` in paths.** To leave the prefixes alone, omit `path_prefixes`. Sending it as JSON `null` stores an empty list, and an empty list matches every path. On a credential that had prefixes, this lets in requests that it didn't match earlier, so the update must include the secret.

**Avoiding duplicate allow entries.** When a credential already covers certain requests, don't create an allow entry for them. The API won't stop you, but in some channels the request can lose its credential.